`leaveSession` begins the final step of the Flutter Video SDK lifecycle recommended by the Zoom plugin, a partner-built Claude plugin in Anthropic's knowledge-work-plugins GitHub repository. The Flutter app calls it to exit the Zoom Video SDK session and then runs cleanup. Leaving and cleanup together form step six of six, coming after the step that handles participant/session events and quality telemetry.